A variant can become cheaper to run while the total bill for an eval hill-climb on a Claude app keeps growing. In the sample status table, the per-run cost moves from $2.60 at round 0 to $2.97 at round 1 and drops to $1.40 at round 2. Over the same rounds, the accumulated amount goes from 2.60 to 9.70 to 12.90. `/claude-api hillclimb` reports the first series in the `$/run` column and the running total in the `spend` column.